**Q: My plan: run the cheap Claude model at minimal effort and let a strong advisor cover for it. Any flaw?**

The flaw is that the executor, the model running the loop, decides when to call the advisor, and lowering its effort can collapse how often it does.

Anthropic saw this in measurements on earlier models using SWE-bench Pro. One pairing consulted on most tasks at the executor's default effort. With effort lowered, it consulted on few tasks, and it then scored below the executor running alone at its default effort.

If you try the plan with the advisor tool (beta), track the consult rate as you reduce effort. Should the rate collapse, restore the executor's effort.